Gemini MCP, the read-only plugin that brings the Gemini digital-asset exchange into Claude, includes two tools related to networks. One is `gemini_get_network` and the other is `gemini_get_assets_for_network`. Both are among the 19 tools shown in the plugin's entry in the Claude plugin marketplace on claude.com, where it is titled "Gemini".